**Annotated listing: a cancelable Claude request with no key in the code (Anthropic Java SDK)**

A desktop tool sends a question to Claude and offers a Stop button. The listing shows the parts that involve the SDK.

```java
// (1)
AnthropicClientAsync client = AnthropicOkHttpClientAsync.fromEnv();

MessageCreateParams params = MessageCreateParams.builder()
    .maxTokens(1024L)
    .addUserMessage("Hello, Claude")
    .model(Model.CLAUDE_OPUS_5_6)
    .build();

// (2)
CompletableFuture<Message> message = client.messages().create(params);

// (3) when the user presses Stop
message.cancel(true);
```

**(1) Credential.** No secret appears here. Besides reading system properties and environment variables, `fromEnv()` is able to find a credential from a CLI sign-in or from Workload Identity Federation, so neither `apiKey` nor `authToken` has to be set. Some credential must exist, though: a client without one gets a 401 error from the Claude API. To hand one over directly, use the builder, giving `apiKey()` a Developer API key or giving `authToken()` an access token such as federation issues.

**(2) Return type.** `AnthropicOkHttpClientAsync` creates a client that is asynchronous from the start, which is why `create` yields a `CompletableFuture<Message>` and not a `Message`. This client supports the same options as its synchronous counterpart, with the difference that most of its methods return futures.

**(3) Cancellation.** On Java 9 or later, canceling the future of a call does more than mark it canceled. The HTTP request is aborted and any retries stop. The SDK also runs on Java 8, so a tool that depends on this effect should require Java 9 or later.